# Design note: what an LLM gateway must preserve for Claude Code auto mode

Claude Code's auto mode depends on server-side checks whose inputs and results travel inside ordinary requests and responses. A gateway that filters, rewrites or caps that traffic can break the checks, so its design should treat the following as untouchable.

On the way upstream, the `safeguards` body field and the beta value `dangerous-tool-use-2026-09-03` must arrive as Claude Code sent them. On the way back, results come in one of two places. A streaming response puts them in `delta.safeguard_results` of its last `message_delta` event, while a non-streaming response has `safeguard_results` at the top level. The response's `tool_use` IDs must also keep their original values. A gateway that changes those IDs is the first thing to rule out when developers report `Auto mode couldn't check this action`.

Size limits need headroom. Adding `safeguards` can make a request up to about 1 MB larger, and a tight limit can surface to developers as `Request too large` or a similar size error.

Verification needs more than one test. Running `claude --permission-mode auto` on v2.1.345 or later, asking Claude to run a shell command, and seeing `Enabled` in the `/status` **Auto mode server** row before and after, with the command executed, proves that the gateway returns `safeguard_results`. It proves this for streamed responses only. The non-streaming code path has to be checked separately for the same fields, and the tool-use IDs are confirmed by comparing a logged request and response on both sides of the gateway.